The Small Business plugin's content-strategy skill, by Anthropic, pulls three kinds of Shopify data in addition to per-SKU revenue and units. Variant performance shows which size, colour or option of a product is actually moving. Inventory on hand keeps the sales brief from pushing a product that is about to stock out. Product images and descriptions flow straight into asset generation downstream, a step that happens outside the brief itself.